**I get that the Zoom Rivet multi-client example runs two clients side by side, but where do they actually work together? Can a bot command call the Team Chat API?**

It can, and the `channels` slash command in the Zoom plugin's rivet-sdk example shows how. The handler is registered on `chatbotClient` (a `ChatbotClient`) but calls `listUsersChannels` on `teamchatClient` (a `TeamChatClient`), passing `payload.userId` as the path's `userId`. It maps `result.data?.channels || []` to channel names, joins them with commas and replies through `say`. An empty list produces "none" in place of the names.

```javascript
chatbotClient.webEventConsumer.onSlashCommand("channels", async ({ say, payload }) => {
  const result = await teamchatClient.endpoints.chatChannels.listUsersChannels({
    path: { userId: payload.userId },
  });

  const names = (result.data?.channels || []).map((x) => x.name).join(", ");
  await say(`Channels: ${names || "none"}`);
});
```